**Verifying business context in a generated data skill**

Documented standard filters and exclusions, defined key terminology, and a clear entity disambiguation section (the part that sorts out types such as user, account and organization) are all things Claude is instructed to confirm before it hands over a company-specific data analysis skill. These three checks appear on the Quality Checklist of data-context-extractor, a skill included in the data plugin of Anthropic's anthropics/knowledge-work-plugins repository.